**Continuing your work on a replacement computer**

Someone who gets a new computer and wants to keep working where they left off in Claude Desktop on third-party (3P) uses an export followed by an import. Before exporting from the old computer, look at what the export actually carries. Importing on the new computer is not the last step: plugins, skills, and scheduled tasks still have to be turned on there, and local MCP servers have to be set up. This export-and-import procedure is called moving to a new device.